**The `name` field in plugin.json**

`name` is the required field of a Claude Code plugin manifest, the `plugin.json` file kept in the plugin's `.claude-plugin/` directory. According to the minimal plugin example in the plugin-structure skill (part of plugin-dev in anthropics/claude-plugins-official), a minimal manifest needs that field alone. The sample `.claude-plugin/plugin.json` for the `hello-world` plugin therefore contains a single key and value:

```json
{
  "name": "hello-world"
}
```